**`authorization_token` on a repository mount**

`authorization_token` is the credential for a `github_repository` mount in Claude Managed Agents, the resource that puts a repository on disk for a session. The token is supplied per mount, so each mounted repository carries its own. A mount is otherwise described by its URL and the optional `mount_path` and `checkout`. The token is collected at session setup, once the agent config is settled, along with the session's other credentials.